**Q: I'm new to legal work and was reading about Eve Legal. Plaintiff firms bill clients on retainer, so manual casework is paid time for them, right?**

No, most plaintiff firms don't work on retainer. They typically take cases on contingency, which means they get paid only when a case settles. Until there is an outcome, the firm itself absorbs every hour spent on manual casework. Anthropic's case study on Eve Legal, an AI-native platform for plaintiff-side law firms, describes two consequences. The labor puts a hard ceiling on how many cases a firm can take, and cases that don't justify the hours often go unrepresented. This unbilled labor is the challenge that the case study says Eve addresses.